"Which login is this tool actually using?" A platform engineer at a university research lab keeps asking this while preparing shared setup instructions. She has more than one way to sign in, and she worries that settings from one terminal session may not act the same in the next, or that credentials may clash without any warning.

Anthropic's webinar "Ship Code Faster with Claude Code on Vertex AI" covers these matters as part of getting up and running with Claude Code on Google Cloud's Vertex AI. It addresses three things. The first is how the two authentication methods, OAuth and API key, differ. The second is how environment variables behave across sessions. The third is how to avoid silent auth conflicts, meaning clashes in authentication that go unannounced. She can watch the webinar on demand through claude.com before she writes her instructions.